**Q: We set a spending ceiling for hill-climbing our Claude app's eval. How do I track it, and must the loop stop dead when we hit it?**

When cost is a guardrail, recompute cumulative spend every round and check it against the ceiling. Add up the spend from the `results.jsonl` files, plus the billed usage on any failed attempts recorded in `errors.jsonl`. Leaving out that billed usage understates the total.

The ceiling is a decision point rather than a hard wall, and it shouldn't be ignored either. If the next round would exceed it, ask whoever set the budget before running. If you reach the limit while the score on the held-out test split is clearly still climbing, offer to continue instead of stopping cold.